Which model does Claude Platform treat as its default? The answer is the newest member of the Opus line, a model with always-on thinking, `medium` as the starting effort level, room for 1M tokens of context and up to 128K tokens of output. That model is Claude Opus 5.6. It follows Claude Opus 5.5 with no price change, so input stays at $4 and output at $20 per million tokens, and cache reads on this model bill at $0.20 per million tokens.